Does a copy of a work document ever leave Microsoft 365 when Claude reads it? It can in one case. Claude may ask for the original of certain files and email attachments and store a copy in the cloud environment or on the computer it runs on; this is in gradual rollout, and not all organizations have it. Apart from that, originals stay in the tenant, retrieval happens only while a query is active, and no file content is cached. This secure proxy design describes how the Microsoft 365 connector handles work or school accounts.